Only by contacting the Anthropic account team can an organization reverse this step on Claude Platform on AWS, because there is no self-service removal. The step enables the Compliance API for the organization and leaves every workspace's safeguards setting as it was. It is the act of getting access to Enterprise Frontier Safeguards (EFS), a beta that still has to be turned on for each workspace afterward.